**cma-dispatcher in direct mode: still need SandboxClaim perms and the auth-delegator binding?**

No. With `-claim-mode direct`, cma-dispatcher needs no SandboxClaim access, no warm-pool access and no TokenReview access.

Each of those belongs to the claim path (`-claim-mode sandbox_claim`), where the dispatcher creates a SandboxClaim naming a warm pool and verifies the pod's projected service-account token with a TokenReview, through a ClusterRoleBinding to `system:auth-delegator`. On the direct path it creates the Sandbox itself, uses no warm pool, and authenticates the pod by a per-sandbox nonce that it accepts only from the address of that sandbox's own Running pod. What it needs there is create, get, list, watch, patch and delete on `sandboxes`, get on `sandboxtemplates`, and create on `secrets`.